The `page` query parameter of the Claude API's beta List Workspaces For Service Account endpoint (`GET /v1/organizations/service_accounts/{service_account_id}/workspaces`) takes an opaque cursor from a previous response's `next_page` field. If that cursor does not match an active membership, the endpoint returns a 400 invalid-request error. The way to recover is to restart pagination from the first page, which means sending the request again with no `page` value.